Review and approval by the account holder stand between a trade instruction that Claude drafts and the market. A request such as "Buy 100 shares of AAPL at a limit of $200" (an illustrative symbol, not a recommendation) becomes a draft that goes to the user's brokerage account, where the user reviews and approves it. This is how the Interactive Brokers (IBKR) integration in the Claude marketplace works, and its listing says that orders are never submitted directly to the market by Claude.